**Is Anthropic's Code Review still a research preview? I tried it a while back and figured it wasn't ready for wider rollout.**

Not anymore. Anthropic announced that Code Review has left research preview and is generally available to Claude Team and Claude Enterprise organizations. The announcement highlighted two changes that came with general availability. Reviews became about 3x faster than they were in the preview, and the review level became something set for each repository, so one organization can run different levels on different codebases. If your organization is on a Claude Team or Claude Enterprise plan, Code Review is available to it as a generally available product.